More than 400 creative professionals work at the Norwegian advertising and marketing group that Anthropic profiles in one of its Claude Enterprise customer stories. That group is TRY, which the case study calls the largest communications group in Norway. By Anthropic's account, TRY uses Claude Enterprise so that its creative staff can concentrate on work for clients instead of routine tasks.